Priya was promoted last spring from senior developer to manager of a twelve-person backend team. She now spends her days on questions that her coding years never raised: how to lead the group, what belongs on next year's plan, and where her own career and those of her reports go as AI changes the work.

One resource aimed at those three questions is the "Guest Lecture Series: Leadership in Engineering," a webinar series on claude.com. Its stated subject is "Lessons on leading engineering teams, roadmap decisions, and career paths in the AI era." Each of Priya's concerns maps to one part of that description: running the team, choosing what goes on the roadmap, and thinking about careers. The series is delivered as webinars and sits among the webinar series listed in the resources area of claude.com.